List project attachments, a Compliance API endpoint for Claude Enterprise organizations, sorts its results by `created_at` ascending and breaks ties by `id`. One exception applies: for a project in the new projects experience, in which Claude runs the work in remote sessions, attachments are sorted by file path instead of `created_at`. Project results themselves are sorted by creation date ascending.